**How does the Ruby MCP weather server call the weather API?**

*Q: I'm reading the Ruby MCP weather tutorial. Where does the HTTP code live, and will it raise if the weather service is down?*

A: It lives in a `HelperMethods` module holding `make_nws_request`, `format_alert` and `error_response`; a tool class gets them with `extend HelperMethods`. The request helper won't raise on a failed call: it returns nil on a non-success response or a `StandardError`. It calls the National Weather Service API (base URL `https://api.weather.gov`) through `Net::HTTP` with a 30-second read timeout:

```ruby
USER_AGENT = "weather-app/1.0"

module HelperMethods
  def make_nws_request(url)
    uri = URI(url)
    request = Net::HTTP::Get.new(uri)
    request["User-Agent"] = USER_AGENT
    request["Accept"] = "application/geo+json"

    response = Net::HTTP.start(uri.hostname, uri.port, use_ssl: true, read_timeout: 30) do |http|
      http.request(request)
    end
    return unless response.is_a?(Net::HTTPSuccess)

    JSON.parse(response.body)
  rescue StandardError
    nil
  end
end
```

Check the return value for nil before using it.